A deficiency in internal control, as defined by the audit-support skill of Anthropic's finance plugin for SOX 404 work, exists when the design or operation of a control does not allow management or employees, in the normal course of performing their assigned functions, to prevent or detect misstatements on a timely basis. The skill gives three evaluation factors: the likelihood that the control failure could result in a misstatement, the magnitude of the potential misstatement, and whether a compensating control mitigates the deficiency.